**Q: My understanding is that the SIL Open Font License 1.1 lets anyone modify and embed a font without paying a fee. Right?**

Yes, subject to conditions. The SIL Open Font License 1.1, which Anthropic's anthropics/skills repository reproduces in THIRD_PARTY_NOTICES.md for its listed fonts, grants permission "free of charge, to any person obtaining a copy of the Font Software," meaning the files released under the license. That person may use, study, copy, merge, embed, modify, redistribute and sell both modified and unmodified copies. Five conditions limit the grant. They concern selling the font by itself, including the copyright notice and license when bundling, using reserved names, using contributors' names in promotion, and keeping the font under the same license.